**Making every command run in the foreground**

Aiko teaches a programming workshop and projects her terminal for the class. She wants students to see each command start and finish in order, with nothing continuing out of sight while she types the next prompt.

Claude Code has a switch for this. Setting the environment variable `CLAUDE_CODE_DISABLE_BACKGROUND_TASKS` to `1` turns off background commands, which are the Bash commands Claude Code runs asynchronously while it responds to new prompts:

```bash
export CLAUDE_CODE_DISABLE_BACKGROUND_TASKS=1
```

The setting removes more than that. Aiko also loses the `Ctrl+B` shortcut and other background features, such as running skills in the background. A command that reaches its timeout stops there instead of moving to the background. Starting Claude Code in bare mode has the same effect as setting the variable.